**`continuousAccessEvaluation`**

On the `microsoft365` entry of `managedMcpServers` in Claude Desktop on 3P (third-party), `continuousAccessEvaluation` accepts `enabled` (the default) or `disabled`. When enabled, it requests Microsoft Graph tokens that last up to about 28 hours but can be revoked within minutes; `disabled` keeps one-hour tokens. Users sign in again after a change. With a Conditional Access policy on IP named locations or Global Secure Access compliant networks, a token presented from outside that network is cut off. Tenants lacking such a policy get no network-based replay protection.